Reviewing options for a laundromat chain's customer-messaging service, an architect notes that the Java client for Claude could have modeled requests and responses as minimal field-holding types. She asks why it didn't, and whether the answer matters for upgrades.

It matters directly. The Anthropic Java SDK stays away from data classes because adding a new field to a data class is not backwards compatible. With data classes, each added field would be a breaking change for applications, and the SDK avoids introducing one every time a class gains a field. Requests are created with the builder pattern:

```java
MessageCreateParams params = MessageCreateParams.builder()
    .model(Model.CLAUDE_OPUS_5_6)
    .maxTokens(1024L)
    .addUserMessage("Tell the customer that dryer 4 is free.")
    .build();
```

The messaging service builds its parameters this way rather than treating `MessageCreateParams` as a data class.